A chip-design company gives its engineers an internal research assistant. After saving new data settings for the workspace, the security lead notices that Anthropic Human Review now shows as off, though nobody switched it off by hand. He asks who looks at flagged cases now.

The change came from turning on Enterprise Frontier Safeguards (EFS), which is in beta on Claude Platform. Under EFS, Anthropic Human Review is always off, and the Claude Console disables it for the workspace at the moment of saving.

Review duty moves to the company. Anthropic may send Safety Cases, and the organization is responsible for reviewing each one it receives. The practical step is to name the people on the team who will review Safety Cases, as part of turning on EFS for the workspace.